A Claude account became something your users could bring to your own product on December 16, 2026. From your connector, app, or website, they could sign up with that account or sign in with it. The Claude Platform feature behind this is called signing in with Claude, and it was released as a beta.